Trying a Claude connector with a single team before an organization-wide rollout takes one custom role. The admin checks just that role during Managed authorization setup, on the Roles step, so people on the built-in User, Admin, Owner or Primary Owner roles go without the connector for now. Widening access later is done from the connector's Configuration tab: "Edit" beside Applied roles lets the admin add further custom roles or the "User, Admin, Owner, Primary owner" option. Team and Enterprise plans get this piloting ability through role-based permissions in Enterprise-managed auth.